**Q: I assumed I'd send my Anthropic API key as a bearer token, like always, when fetching workspace rate limits on Claude Platform on AWS. Is that right?**

The AWS form of this call authenticates differently. For List Workspace Rate Limits (`GET /v1/organizations/workspaces/{workspace_id}/rate_limits`) on Claude Platform on AWS, Anthropic's curl example signs the request with SigV4, the AWS request-signing scheme, instead of sending an Anthropic API key. Two curl options do the signing:

```bash
--aws-sigv4 "aws:amz:$AWS_REGION:aws-external-anthropic" \
--user "$AWS_ACCESS_KEY_ID:$AWS_SECRET_ACCESS_KEY"
```

The first option names the region and the service, which is `aws-external-anthropic`. The second supplies your AWS access key ID and secret access key, joined by a colon. The `Authorization: Bearer $ANTHROPIC_API_KEY` header belongs to the version of this call made against `api.anthropic.com`.